# Design note: running a proxy in front of Google Cloud's Agent Platform for Claude Desktop on 3P

**Context.** Requests from Claude Desktop on 3P travel through the organization's own proxy on the way to Google Cloud's Agent Platform (formerly Vertex AI). Some of those requests ask the provider to review what Claude is about to do.

**Decision.** The proxy forwards every request unchanged.

**Reason 1: Manual mode.** From Claude Desktop 19.39161.1, Claude tab sessions in Manual mode ask the provider to review shell commands and sub-agents, and no setting disables this. If the proxy refuses requests that ask for the review, turns in the Claude tab can fail.

**Reason 2: Auto mode.** Claude Code runs Claude Desktop's sessions, and its built-in safety check ("client-side checks" in announcements) covers for a provider that doesn't review actions. It ends for all organizations at 18:00 UTC (10 AM Pacific Time) on February 16, 2027. From then on, only the provider's review ("server-side checks") remains, and an action that needs a review but receives none waits for a user's approval or doesn't run.

**Verification.** Before the end date, start a Code session in Auto mode on one device for each selectable model and read the diagnostic report. The test passes only when a `verdict` line is present and a `no_verdict` line is absent. When the test's results table points to a gateway, the thing to inspect is the proxy set with a base URL key.

**Rejected option.** Changing **Server-side Auto mode checks** accomplishes nothing here, since that setting has no effect with this provider.